Claude Cowork's file deletion prompt appears whenever Claude is about to permanently delete a file, and it cannot be skipped. The prompt is constant across both permission modes: "Ask before acting", the default, where Claude pauses before actions like sending an email, and "Act without asking", where Claude does not pause for those actions. Permanent deletion always waits for the user's answer.